A community radio volunteer likes to know what an add-on can actually do before connecting it. Descriptions of features are not enough for him; he wants the list of named actions.

The Spotify plugin's page in the Claude marketplace gives that list under the heading "Tools". It names six:

```
create_playlist
get_currently_playing
search
add_to_library
fetch_tracks
Remove_from_library
```

Five of the names are written entirely in lowercase, while `Remove_from_library` begins with a capital R on the listing. The page gives the tools by name only, so he can read them alongside the abilities it describes for Spotify in Claude: asking for songs, artists, albums or playlists, finding podcasts and audiobooks, seeing where Spotify is playing and switching devices, and, for Spotify Premium listeners, getting a personalized playlist from a described vibe.